**Troubleshooting Managed Agents sessions after creation**

These entries cover Claude Managed Agents sessions made with `client.beta.sessions.create()` in the TypeScript SDK. A session is a running instance of a pre-created agent.

**The Console link shows "Session not found."** The live view is at `https://platform.claude.com/workspaces/{workspace}/agents/sessions/{session.id}`. The value `default` is correct for `{workspace}` only when the API key comes from the organization's Default workspace. Otherwise insert the workspace's ID. Searching the session response for it will not help, because the field is not there; read the ID from the Console URL bar or keep it in configuration.

**A spend cap cannot be attached to an existing session.** The `budget` field, `{type: "limit", max_list_cost: {amount, currency}}`, must be present at creation. Later it can be modified or removed, but never added. Create a new session with the cap included.

**The cap is a hundred times lower than intended.** The amount is counted in cents. A value of `"500"` limits the session to $5.

**A memory store cannot be added with `resources.add()`.** Files, GitHub repos and memory stores listed in `resources` are attached to the container at startup, and memory stores have no later route. Start a new session with the store in that array.

**MCP credentials or secrets are missing.** Check `vault_ids`, the optional array of vault IDs that begin with `vlt_`. Vaults provide MCP credentials that refresh automatically, along with `environment_variable` secrets that are substituted at egress. Update requests that set `vault_ids` are rejected, so the IDs belong on the create call.